**`otlp_resource_attributes`**

`otlp_resource_attributes` is a Claude Office add-in manifest key that adds attributes to the OpenTelemetry Resource on every span. It follows the `key1=value1,key2=value2` format of the standard `OTEL_RESOURCE_ATTRIBUTES` variable and is meant for collectors that require specific resource attributes for routing or attribution. An example value:

```
team.name=platform,deployment.environment=prod
```

The add-in already sets `service.name`, `service.version` and `git.sha`, and values supplied through this key are merged on top.